**Keeping an answer limited to your own documents**

A person who wants Claude to draw solely on the documents they provided needs to keep outside results out of the answer. One way is switching off the toggle in the + menu, and where that toggle is missing, an instruction in the prompt not to search does the job. The feature involved is web search. It starts enabled on Free, Pro, Max and Ultra plans, whereas Team and Enterprise plans start with it disabled until an admin enables it.